**Designs and decks compared: the Design and Slides beta in Claude Desktop**

In a beta announced on November 19, 2026, Claude Desktop can create two types of editable output when it runs through a provider that an organization configures, such as Amazon Bedrock, Google Cloud, Microsoft Foundry, or a compatible gateway the organization operates. One type is a design, such as a wireframe. The other is a slide deck.

| | Design | Slide deck |
|---|---|---|
| Command to start | `/design` | `/slides` |
| Other way to start | Artifacts page | Artifacts page |
| Where it is edited | Directly in the artifact | Directly in the artifact |
| Export formats | HTML, PDF, PNG | PowerPoint, PDF, HTML |
| Sharing with other users inside Claude | Not possible | Not possible |

**Where the two match.** Both types can be started from the Artifacts page, and Claude can pick either one on its own without a typed command. Each is edited in the artifact, which holds the result that Claude produced. Neither a design nor a deck can be shared with other users inside Claude. HTML and PDF are export options for both.

**Where they differ.** The starting commands differ, with `/design` for a design and `/slides` for a deck. Each type also has one export format that the other's list lacks. PNG appears among the formats for designs, while PowerPoint appears among the formats for decks. Someone who needs a PowerPoint file should ask for a deck, and someone who needs a PNG image of a wireframe should ask for a design.